While cataloguing what an Office add-in left on an old laptop, a systems administrator finds small entries with random IDs that match no running task. The machine last ran Claude in early December 2026.

These are probably crash-detection data. Claude for M365 versions of December 3 to 7, 2026 kept one record in `claude-office-inflight` for each open pane and left one marker in local storage for each pane that closed. A record held details such as a random ID, the Office app, when the pane loaded, whether it was visible, and the name of a running tool call. A marker held the random ID alone. Neither contained document, conversation, or account details. Current versions keep neither kind, and they delete any they find each time a Claude for M365 add-in using the same store opens, so opening a current version clears them.